**Which roles belong in my internal admin tool's dropdown?**

*Building a form on top of the Admin API where IT picks a role for a Claude Enterprise member. I've seen five role values. Offer all of them?*

Offer two: `user` and `managed`. Those are the only roles the Admin API can assign, both when you create an invite and when you update a member's role.

Reads can return any of the five values, so your tool should still display `owner`, `membership_admin` and `primary_owner`. These three administrative roles are assigned in claude.ai organization settings. The API also cannot modify or remove members who hold them, so disable the edit and remove buttons on those rows. Choosing `managed` needs a key with `write:rbac_groups` as well as `write:members`.